**Pairing session: building a status panel for multiagent sessions**

Two engineers are designing a dashboard for Claude Managed Agents (beta). Their sessions are multiagent, meaning they run several threads, and each session has a `budget`, a hard cap on cost at public list rates.

**Ines:** My draft has a budget bar per thread. Where do I read each thread's cap?

**Tomas:** There isn't one. The session has a single budget that every thread draws on, so draw one bar from the session's `usage.list_cost` against `max_list_cost`.

**Ines:** Our threads use different models, though. Which rate applies?

**Tomas:** Each thread is priced at its own served model. Advisor consultations go against the same budget, at the advisor model's rates.

**Ines:** Then when the bar fills, I can grey out all threads together.

**Tomas:** That would be wrong at times. Threads pause independently as the shared cap is reached. One may show `budget_reached` while another is still completing its in-flight request.

**Ines:** What if a thread is waiting on us for a tool confirmation at that moment?

**Tomas:** A pending ask outranks the cap. With one thread on `requires_action` and another paused at `budget_reached`, the session itself reports `requires_action`. The panel shouldn't read that as proof that budget remains.

**Ines:** Should the approve button be disabled until someone raises the cap?

**Tomas:** Leave it enabled. The request still needs its answer, and the answer is a settle event, one that completes work in progress, which the budget doesn't block. It gets recorded without triggering a new model request. The work that the budget paused resumes once the budget is changed or removed.